**Q: Some of our customers still use Internet Explorer. I assumed the Zoom Cobrowse SDK runs in any desktop browser, so they should be fine, shouldn't they?**

No. According to the zoom-cobrowse-sdk skill in the partner-built Zoom plugin for Claude, Internet Explorer is not supported by the Zoom Cobrowse SDK. The supported browsers are Chrome 80+, Firefox 78+, Safari 14+ and Edge 80+. Even in those browsers, privacy modes and third-party cookie requirements impose limitations. The skill says that reconnection after a page refresh needs third-party cookies enabled, and it names browser privacy mode, Safari with "Prevent cross-site tracking" enabled, and Chrome with "Block third-party cookies" enabled as affected scenarios. Its guide on the topic is `troubleshooting/browser-compatibility.md`.